Pasting questions into the app by hand and eyeballing the answers is how a home-brewing troubleshooter built on Claude gets checked today. Its developer has sample questions and an agreed way to grade them, and wants one command that says whether a new prompt helped.

That command is the eval runner, and it has five jobs:

1. Load the inputs.
2. Run the app against each input.
3. Grade each output.
4. Write per-case results to disk.
5. Print a summary line.

The summary line shows the headline score with a confidence interval beside it. The interval lets the developer tell signal from noise when the number moves between prompts. The runner can be a script, a test file or whatever fits the repository.